**Removing a key registration keeps getting rejected**

*I have `DisableKey` on Claude Platform on AWS and I'm trying to clean up an old key entry, but the request won't go through. Ideas?*

Check whether a workspace still uses that key. `DisableKey` authorizes `DELETE /v1/organizations/external_keys/{id}`, and the request is rejected for as long as any workspace uses the key.

Two other things are worth confirming. The `{id}` segment must be the URL-encoded KMS key ARN, and the grant must use `Resource: "*"` because the action is account-scoped.

When the call succeeds, it removes the customer-managed encryption key (CMEK) registration, meaning your organization's record of that AWS KMS key ARN. The key in AWS KMS is not disabled or changed by it.